At a wine importer on Claude Enterprise, a developer has a working Python job that lists staff Claude caps. A colleague wants to try the same call by hand with cURL and copies over only the key, since that is all the Python job appears to configure.

The Python job looks simpler because the SDK does part of the work. For the Spend Limits API, the SDK and the `ant` CLI send the `anthropic-version` header on their own, and Anthropic's examples for them read the Admin API key from the `ANTHROPIC_API_KEY` environment variable, so the client is created as just `anthropic.Anthropic()`.

A cURL request gets no such help. Calling `GET /v1/organizations/spend_limits/effective` by hand takes two headers: `x-api-key`, holding the Enterprise Admin API key (with the `read:spend_limits` scope for this call), and `anthropic-version`.